A forum post from months ago convinced the builder of a home-repair advice tool that a certain speed option exists for her Claude API setup, at a certain price. She is about to plan around it.

Details like that can change, so `/claude-api latency-optimize` takes them only from a page fetched in the current session. The rule covers five kinds of fact: availability, parameters, headers, limits and prices. Memory is not an accepted origin for them, and neither is the latency guide itself.

Finding the right page is built in. Each lever, meaning a kind of change that may shorten the wait, names its row in a list of live pages, and that page is fetched before its details are used. If the fetched page and the guide disagree about the option's price or availability, the fetched page wins.